"Mirror your company's org chart" is a Claude Enterprise group pattern that creates one Claude group per department or team, so controls land on department lines. It fits when controls only need to vary by department and not by risk, and the shape typically already exists in the identity provider. Its drawback is that a risk boundary cutting across departments has no group to attach to until one is added.